**Q: We're halfway through a project, and our Primary Owner just canceled our Claude Team subscription. Are we all about to be locked out today?**

No. After a Claude Team plan subscription is canceled, your team continues to have access to Claude until the end of the current billing cycle. The cancellation means that the organization won't be charged for the next cycle, so plan your remaining project work around the date that the current cycle ends. One action does end access right away: if a member is removed from the Team plan, that person loses access immediately, without waiting for the cycle to finish.